**Q:** Claude Code's Bash sandbox doesn't cover things like my hooks and local MCP servers. What can I do if I want limits on those too?

**A:** Run Claude Code (local mode) in a container or virtual machine with a network allowlist. That setup limits the tools and commands that run outside the Bash sandbox.

The extra layer matters because Bash sandboxing covers the shell commands Claude runs with the Bash, PowerShell, and Monitor tools, and the programs they start. Claude's file and web tools, such as Read, Write, and WebFetch, run outside it and follow your permission rules. Command hooks, local MCP servers, and your status line command can run with the same access you have on your computer. Excluded commands and unsandboxed retries can also run outside the sandbox.